**Questions and answers on theming Claude Code in the Claude desktop app**

*I saw a changelog headline about making Claude Code look different on desktop. What did Anthropic actually announce?*

The Claude changelog entry is titled "Theme Claude Code on desktop," and it announced that people can theme Claude Code in the Claude desktop app using mods. A mod is a customization for Claude Code. With one, a user can set the colors of the Code tab, which is where Claude Code runs in the desktop app, and place a backdrop behind the conversation.

*Mods only change how Claude Code behaves, right? They can't touch the look of the app?*

That was the earlier scope, but it no longer covers everything. Before the desktop theming update, mods could already change what Claude Code does. Anthropic's changelog says the update added appearance to that, so a mod can now also change how the Code tab in the Claude desktop app looks. Theming therefore uses the existing mod mechanism and extends it from behavior to the visual side of the Code tab.

*What can a theme mod control?*

Anthropic lists three things for the Code tab in the Claude desktop app. A theming mod can set the tab's colors, it can pick light mode or dark mode, and it can put a backdrop behind the conversation with Claude. The backdrop does not have to be a still one, because an animated backdrop is also supported.

*I'm new to all this and have never made a mod. How would I even get going with a custom theme in the desktop app?*

Open a local session in the Code tab of the Claude desktop app and ask Claude to make a mod for you. Anthropic's example is a theme that is cream in light mode and dark brown in dark mode, so a request could simply describe those two colors and the mode each belongs to. The starting point Anthropic gives is a local Code tab session.

*My understanding is that I need a fairly recent Claude Code version before color changes work. Is that correct?*

Yes. According to Anthropic's changelog, changing colors needs Claude Code 2.1.324 or later. The theming feature itself was announced as available in the Code tab of the Claude desktop app. The version requirement is stated specifically for color changes, so anyone running a Claude Code release older than 2.1.324 does not meet it for a mod that sets the Code tab's colors.

*I track Claude changelog entries by category for my team. Which labels does the desktop theming entry carry?*

The entry "Theme Claude Code on desktop" carries three labels in the Claude changelog. Its feature is Plugins, its surface is Desktop, and its department is Engineering. The Desktop label matches where the capability is offered, since theming with mods applies to the Code tab of the Claude desktop app.